**Q: So if I'm reading a comps table the way Anthropic's comps-analysis skill suggests, I should expect the faster-growing companies to carry higher multiples, right?**

Usually, yes. The comps-analysis skill in Anthropic's financial-services repository lists this among its sanity checks for comparable company analyses and calls it the growth-multiple correlation: higher growth usually means higher valuation multiples, such as EV/Revenue or P/E. A companion check is the size-efficiency trade-off, which says that larger companies often have better margins because of scale benefits. Both are worded as tendencies, with "usually" and "often", unlike the skill's margin-ordering test, which it describes as always true by definition.